# Handing an OAuth token and its lifetime to the Rust client

A fintech startup's Rust reconciliation service gets tokens from an OAuth server using a client ID and secret. The developer knows that `ClientBuilder::credentials()` in the Anthropic Rust SDK (beta) accepts an async token-fetching function, but not what that function should return or how to report when the token runs out.

The function returns an `anthropic::credentials::AccessToken`. Create it with `AccessToken::new(secret)`, and attach a lifetime with `.expires_in(lifetime)` when the server supplies one. The lifetime is optional. The `oauth2` crate's `exchange_client_credentials()` can fetch the token:

```rust
let client = ClientBuilder::from_env()
    .credentials(async move || {
        let request = oauth.exchange_client_credentials();
        let token = request.request_async(&http).await?;
        let access_token = AccessToken::new(token.access_token().secret());
        anyhow::Ok(match token.expires_in() {
            Some(lifetime) => access_token.expires_in(lifetime),
            None => access_token,
        })
    })
    .build()?;
```

In this code, `oauth` is an `oauth2` `BasicClient` configured with the ID, secret and token URL, and `http` is a `reqwest` client.